**Q: Who is AIG, and why does the name come up in connection with Anthropic?**

AIG is a global insurance organization. It helps businesses and individuals in over 200 countries and jurisdictions protect their assets and manage risks. The connection to Anthropic is a customer case study titled "Reinventing commercial underwriting," which Anthropic published about AIG. That case study describes how the insurer worked with Anthropic to bring Claude into its underwriting process through a tool called Underwriting by AIG Assist, and how AIG later extended Claude to its claims organization.